**What cases should acceptance criteria cover? I usually just describe the feature working.**

Describing the feature working covers only the happy path, the run where everything goes as planned. The write-spec skill in Anthropic's product-management plugin (GitHub repository anthropics/knowledge-work-plugins) advises covering three kinds of case: the happy path, error cases and edge cases. It also asks for negative test cases, which state what should NOT happen.

The skill's single sign-on (SSO) checklist shows the mix. "SSO login creates a new account if one does not exist" describes an expected outcome, while "Failed SSO attempts show a clear error message" handles an error case. A complete set would also say which outcomes must not occur.